Callers who cannot use a model learn nothing from the Claude API about whether that model is real. A request naming a nonexistent model and a request naming a model unavailable to the caller's organization get matching answers. Each comes back as a 404 of type `not_found_error`, with a message beginning `model: <id>`, where `<id>` stands for the model ID.